A wedding florist named Theo opens a draft email meant for a hotel's events manager. Before reading the body he has two questions: does this sound like him, and what reason does it give for writing now?

The outreach-composer skill in Anthropic's Small Business plugin has Claude answer both at the top. Its output template opens with a heading that names the recipient, followed by two lines:

```
## Outreach — <who it's for>

Voice: <one line on what was matched, or that a profile was just built>
Hook:  <the specific thing this is grounded in, and its source>
```

The Voice line tells Theo what writing style was matched, or that a voice profile was just built. The Hook line names the specific thing the outreach is grounded in and where it came from. In the template's worked example, it reads "Permit filed for the Kellogg Street building, Mar 14 (county records)."